**A block lost its marker and still reads from cache**

Turn 4 of a Claude API conversation had a cache breakpoint on its final block; by turn 5 that breakpoint is gone from there and attached to the new message. Nothing is lost by this. Blocks marked on earlier requests continue to be served as hits, so the relocation cannot explain a miss, even though it appears in every comparison of neighbouring request bodies. The field doing the moving is `cache_control`, and it should be removed from logged payloads before they are diffed.